Stable is the status of Claude's computer use tool on each of the seven platforms listed for it. Those are the Claude API, Amazon Bedrock, Amazon Bedrock (bedrock-runtime), Claude Platform on AWS, Claude Models on Google Cloud (Anthropic managed), Claude Models on Google Cloud (Google managed) and Microsoft Foundry. The tool gives Claude screenshot, mouse and keyboard control of a desktop environment.